**Questions and answers: `traces.max_content_bytes` in the Anthropic Terraform provider**

*Where does this field appear?*
It is a read-only Number inside the `traces` attribute of the `anthropic_telemetry_destination` data source. That data source, part of the public beta Anthropic Terraform provider, describes an OpenTelemetry destination, meaning an OTLP/HTTP endpoint that receives exported spans from an organization's workspaces.

*What does the number limit?*
It caps the content of a single exported span, measured in bytes. No one span can contain more content than this.

*Which data counts as content?*
Model prompts and responses count, and so do tool inputs and outputs.

*What happens to content that exceeds the limit?*
The API shortens it to the `max_content_bytes` size, and it does so before delivering the span.

*How should a `null` value be read?*
A `null` in `traces.max_content_bytes` means that the API's maximum is the only one that applies.

*Can a `metadata_only` destination have a value here?*
Yes. The field `traces.content_mode` says what the exported spans contain, and a destination whose mode is `metadata_only` holds on to its `max_content_bytes` value. The limit takes effect once `content_mode` is `content`.

*Does the value survive when the destination isn't receiving traces?*
It does. The Boolean `traces.enabled` says whether the destination receives traces, and a destination where it is false keeps its other settings.